Priya runs the catalogue for an online furniture shop. Yesterday she submitted a large set of product-description requests to Claude in one group, and she now wants the answers back on disk. She has the group's identifier but does not know which call returns the output.

The group she submitted is a Message Batch, and the Claude API call she needs is Retrieve Message Batch results: `GET /v1/messages/batches/{message_batch_id}/results`. The endpoint takes a single path parameter, `message_batch_id`, a string holding the ID of the Message Batch. It streams the results as a `.jsonl` file, so Priya can write the stream straight to a local file:

```bash
curl https://api.anthropic.com/v1/messages/batches/$MESSAGE_BATCH_ID/results \
    -H 'anthropic-version: 2026-10-21' \
    -H "Authorization: Bearer $ANTHROPIC_API_KEY" > descriptions.jsonl
```